**A vendor's app charges Claude usage to you: where the money comes from**

Say your company has linked its Claude organization to a vendor's OAuth app, and the vendor marks requests for you to pay. Those charges land on your own organization's account. Credit purchased for it in the Claude Console can pay them, and an organization on invoiced billing receives an invoice for them instead. Swap the roles so that your app bills a customer, and the same test applies to the customer's organization. Linked billing, in beta on Claude Platform OAuth, is the feature behind this arrangement.